**`messages.create` inside a route handler**

`messages.create`, the Claude API function used in a short script, keeps the same shape in a real product. There it is wrapped in a route handler, the server code that answers requests to an endpoint. A summarize endpoint, for example, pulls a meeting transcript from the database, sends it to Claude with a system prompt such as "extract insights and risks," saves the result back on the row, and returns it to the UI. The call itself, in the Anthropic TypeScript SDK with the text held in `transcript`:

```typescript
const response = await client.messages.create({
  model: "claude-sonnet-5",
  max_tokens: 2048,
  system: "extract insights and risks",
  messages: [{ role: "user", content: transcript }],
});
```